**I'd love to open my MCP server to the public, but one of its tools needs AI-generated text and I'm nervous that strangers will run up a huge bill on my account. Is there a pattern for this?**

Use sampling, the Model Context Protocol (MCP) feature in which a server asks the connected client to call a language model like Claude on its behalf. Publicly accessible servers are where sampling is most valuable. If your server called Claude directly, it would rack up AI costs for every user, and random users could generate unlimited text at your expense. With sampling, each client pays for its own AI usage and still benefits from your server's functionality.